Betas limited to selected organizations are granted per Anthropic organization, which matters for Claude Models on Google Cloud (Anthropic managed). Setting up that platform produces a new organization, separate from whatever the company used before, and the new one does not inherit the old one's place in such a beta. Code that depends on the beta needs the new organization to have the same access in its own right.